# Self-check: Compliance Access Keys, plugin reads and connector activities

These exercises assume a Claude Enterprise organization with the Compliance API on and a Compliance Access Key holding `read:compliance_org_data`. The Plugins API and the Connectors API (beta, and unavailable with HIPAA readiness enabled) are both part of the Admin API.

**1. A parent-level key lists plugins with no query parameters. Does it see the whole tree?**
No. One Plugins API call reads one organization, here the linked organization in which the key was created. Passing `organization_id` with another linked organization's UUID or `org_`-prefixed ID selects that one.

**2. Which key can never leave out `organization_id`?**
A key that has no organization of its own.

**3. Can a key restricted to one organization read a sibling's marketplaces?**
It can't. Its reads stay within its single organization.

**4. A script lists a plugin's versions, then downloads the files from a member's personal marketplace. What can the Activity Feed record?**
Only the download, as `claude_plugin_archive_accessed`. No other Plugins API read can be recorded.

**5. A requested connector is now available, but the feed has no `admin_connector_request_resolved` for it. What is a likely explanation?**
An owner approved the request in claude.ai by adding the connector, which normally records `mcp_server_created` alone. That activity also appears when an API key's approval adds a connector.

**6. Is the `mcp_server_id` on `admin_connector_request_resolved` a connector's `id`?**
No. It identifies the directory connector that the request concerned. If the decision was made in claude.ai, the value can also be an older identifier.